What has to be decided, when the decision is due, and who needs to own it are the questions that a transition blueprint lays out for CIOs and technical leaders taking AI out of the pilot stage. Anthropic and Accenture included that blueprint in their guide "Deploying AI from pilot to production," which Anthropic announced in September 2026.